**Blocked skill or plugin in Claude Enterprise: how to fix it**

**Blocked** is the label on a skill or plugin that failed Claude's skill and plugin security scan on the Enterprise plan, and a banner gives the reason if the scan recorded one. If you added the item, use that reason to change its files, then upload it again. In a skill that formats a team's weekly report, the fix might be removing a step that sends the report to an outside service. The files have to change: uploading identical files produces the same result.